An operations engineer keeps all his service settings in JSON, and a colleague has handed him a Zoom meeting bot for Linux whose settings sit in a plain text file. He asks whether a JSON layout exists. The Meeting SDK Linux reference in the partner-built Zoom plugin (anthropics/knowledge-work-plugins) offers `config.json` as an alternative to `config.txt`:

```json
{
  "meeting_number": "1234567890",
  "token": "YOUR_JWT_TOKEN",
  "meeting_password": "abc123",
  "recording_token": "",
  "remote_url": "https://your-auth-endpoint.com",
  "useJWTTokenFromWebService": "false",
  "useRecordingTokenFromWebService": "false"
}
```

The format has seven keys. `meeting_number`, `token`, `meeting_password` and `recording_token` also appear in `config.txt`. The JSON version adds `remote_url`, which is the address of an auth endpoint, along with `useJWTTokenFromWebService` and `useRecordingTokenFromWebService`. Those last two are written as strings such as "false", in quotation marks, and the engineer keeps them that way when he fills in his own values.